**Ghost accounts in a Claude organization**

Ghost accounts are seats that SCIM originally provisioned with the wrong email. They may remain in a Claude organization after a OneLogin attribute mapping is fixed, occupying seats that can never be used. If they fill all contracted seats, new logins fail with an out-of-seats error despite the corrected mapping. Anthropic Support deprovisions them on request. Afterward, people with the corrected email may need to be re-invited or re-provisioned. This concerns Enterprise plans and Console organizations using SCIM provisioning.